Pass rate, in the Claude Cookbook guide "Summarization with Claude" (August 7, 2024), is the share of rows labeled `PASS` for one model and prompt pair in the Promptfoo evaluation results. The Python code computes it with pandas, where `col` is that pair's result column:

```python
pass_rate = (df[col] == "PASS").mean()
```

The rates are drawn as a grouped bar chart titled "Pass Rate by Model and Prompt". A seaborn box plot shows how the numeric scores are distributed, and `describe()` supplies the summary statistics.